Chiara's platform team is about to deploy a `managed-settings.json` file for Claude Code. She worries that it will knock the desktop app's coding sessions off the inference provider and models that the company chose months ago.

Those choices belong to the group that Claude Desktop on third-party (3P) calls "Always applied" keys. For Code, the app's embedded Claude Code interface, Claude Desktop passes keys such as the inference provider and models directly to the Claude Code process. Claude Code's own managed settings, including the file Chiara's team is deploying, leave these keys unaffected. Some always-applied keys have exceptions, so she should check the specific keys she relies on.

Her real risk lies in the other group. Keys applied as managed policy, such as the sandbox's folder and network limits, are by default ignored once a session has Claude Code's own managed settings.